Recurring Claude jobs keep firing at a fitness-class booking company, even for staff whose networks were dropped from the approved list. The engineering manager needs one fix for a single user and another for everyone.

The Claude Enterprise IP allowlist (beta) doesn't stop a blocked user's cloud scheduled tasks, so other controls are needed.

For one user, either remove them from the organization or take away any custom roles that give them the scheduled tasks permission. New runs for that user then stop.

For every member, an owner can turn off the **Scheduled tasks** setting. In claude.ai, open **Organization settings**, go to the Capabilities settings page (`https://claude.ai/admin-settings/capabilities`), and find the **Remote sessions** section. One exception remains: scheduled tasks that belong to Claude in Slack can keep running.